Having the Claude API server move a refused request to Claude Opus 4.8 takes a beta call from PHP. The request below targets Claude Fable 5.2 through `$client->beta->messages->create()` in the Anthropic PHP SDK. It opts in to the beta with `betas`, and it names the backup model in an array given to `fallbacks`.

```php
$message = $client->beta->messages->create(
    model: 'claude-fable-5-2',
    maxTokens: 16000,
    betas: ['server-side-fallback-2026-07-01'],
    fallbacks: [['model' => 'claude-opus-4-8']],
    messages: [['role' => 'user', 'content' => 'Solve: 27 * 453']],
);
```